The network at Leila's office dropped briefly during a transfer, and as the QA tester she has to decide whether the file that landed is complete and correct.

The file came from the Claude API's beta Download Eligibility List endpoint, which delivers the file of one version of an eligibility list to platforms that Anthropic has approved for this:

```
GET /v1/user_profiles/eligibility_lists/{eligibility_list_id}/content
```

Anthropic's instruction for that endpoint is a two-part comparison. Leila measures her copy's length and compares it with the version's `file.size_bytes`. She also computes the copy's SHA-256 hash and compares it with the version's `file.sha256`. Both values must agree. If either one differs, even when the other matches, she downloads the file again.